**We're moving to one Claude Code session per runner, some of them spawned on demand. What size do the containers get, and where do I set that for the on-demand ones?**

Each container gets the values for a single session: to start, 4 GiB of memory as both request and limit, a request of 2 CPUs and a limit of 4 CPUs. This sizing applies at `--capacity 1`, the setting that the hardening guidance for Claude Code self-hosted environments (public beta on Team and Enterprise plans) recommends, and it applies to on-demand runners as well.

With on-demand runners, the values belong on the workload that your `spawn-runner` hook submits. If the hook submits a Kubernetes Job, for example, put them in the Job's pod template.